**Allergen checks in a school kitchen**

Kitchen staff photograph ingredient labels on deliveries, and Declan's inventory system uses Claude Opus 5.6 through the Claude API to pull out allergens. Results look good in testing, so a manager proposes letting the system mark products "nut-free" automatically.

A single missed word matters here, and that puts the job in a category needing a person in the loop. Claude, including Claude Opus 5.6, should not be used without human oversight for tasks that require perfect precision or involve sensitive image analysis. Its image interpretations should always be carefully reviewed and verified, above all in high-stakes use cases. Low-quality or rotated photos, for instance, can cause mistakes.

Declan keeps Claude as the first reader. The system shows the extracted ingredients next to the label photo, and nothing is marked safe until a staff member compares the two and confirms.